A tutoring platform's support engineer has two tickets open. One customer needs a single stored detail corrected, and another has closed their account. Both were registered in the Claude API beta as user profiles, the records an organization keeps for its end customers.

One path serves both tickets, with the method choosing the action:

```
GET    /v1/user_profiles/{user_profile_id}
POST   /v1/user_profiles/{user_profile_id}
DELETE /v1/user_profiles/{user_profile_id}
```

For the first ticket, he sends GET (Get User Profile) to check the details stored for the profile. He then sends POST (Update User Profile) with only the field that needs changing, because fields that aren't sent are left as they are. For the second ticket, he sends DELETE (Delete User Profile), which removes the profile. An end customer closing their account is the example Anthropic's API reference gives for deletion.